**Code Execution Result block in Programmatic Tool Calling**

A Code Execution Result is the content block in a Claude API response that reports how a script went after Claude ran it in the code execution environment. It shows a status and the script's stdout. The Claude Cookbook example of Programmatic Tool Calling (PTC, where Claude writes code that calls tools), published November 24, 2025 with `claude-sonnet-4-6`, displayed the status as "Success (exit 0)", followed by printed text that began:

```
Found 8 engineering team members

Employees who exceeded $5,000 standard budget: 3
```